**How to approve or deny a paused tool call in Managed Agents (Ruby SDK)**

In Claude Managed Agents, a tool call can be held until your program decides whether it may go ahead. These steps handle that inside a Ruby event loop, using the `client.beta.sessions.events` methods.

1. Match both tool event types. Tool calls appear on the stream as `:"agent.tool_use"` or `:"agent.mcp_tool_use"`, and `event.name` holds the tool's name.
2. Test `event.evaluated_permission == :ask`. That value marks a paused call. It occurs under the `always_ask` permission policy, and under `auto` when no determination was reached.
3. Make the decision. `approve(event)` below is a function that you write yourself. It can ask a person or apply a rule of your own. If the run is unattended, the answer is `"deny"`.
4. Send a `user.tool_confirmation` event. Set `tool_use_id` to the id of the tool-use event, and set `result` to `"allow"` or `"deny"`.
5. Stay in the loop while the session waits. An idle event whose stop reason is `:requires_action` is no reason to leave.

```ruby
stream.each do |event|
  case event.type
  in :"agent.tool_use" | :"agent.mcp_tool_use"
    puts "\n[Using tool: #{event.name}]"
    if event.evaluated_permission == :ask
      client.beta.sessions.events.send_(
        session.id,
        events: [{
          type: "user.tool_confirmation",
          tool_use_id: event.id,
          result: approve(event) ? "allow" : "deny"
        }]
      )
    end
  in :"session.status_idle"
    break unless event.stop_reason.type == :requires_action
  in :"session.status_terminated"
    break
  else
    # ignore other event types
  end
end
```

Here `stream` is the result of `client.beta.sessions.events.stream_events(session.id)`. The confirmation goes out from the tool-use branch, because each paused call is answered at its own event. The idle branch merely chooses between continuing and stopping.